"Spent today" on a tabletop-miniatures shop's admin page never moves. The developer fills it from the Admin API's `GET /v1/organizations/cost_report`, hoping to track the shop's Claude painting-advice bot through the day.

That legacy report has daily granularity and ends at the most recent UTC midnight, so the current day is never in it. On Claude Platform, dollars for today are available from one place: `GET /v1/organizations/analytics/cost`, part of the beta Usage and Cost Analytics API. Raw requests to it carry `anthropic-beta: analytics-usage-cost-2026-08-24`.

The figure is complete only up to the response's `data_refreshed_at`. Data typically lands within 4 hours and can take up to 24, so the developer relabels the field "Spent as of" and prints that timestamp beside it. The `amount` field is a decimal string in cents, after discounts and before credits.